**Q: I've always put the friendly label for my MCP tools in `name`, since that's what clients show to users. Is that still right?**

That habit comes from past specs, which used `name` as a display name. Under the Model Context Protocol (MCP) 2026-07-28 schema, a `Tool`'s `name` is meant for programmatic or logical use, and it is displayed only as a fallback. The label for people belongs in the optional `title` field, which is intended for UI and end-user contexts. A good `title` is readable even by someone who doesn't know the domain's terminology.

```json
{
  "name": "get_weather",
  "title": "Weather Information Provider",
  "inputSchema": {
    "type": "object",
    "properties": { "location": { "type": "string" } },
    "required": ["location"]
  }
}
```

Code refers to `get_weather`, while users see "Weather Information Provider".